**Q: Half of what I post in Slack is short replies like "agreed, let's do that." How would a generated standup make sense of those?**

The `standup` command in the partner-built Slack plugin (anthropics/knowledge-work-plugins) has a step for this. For messages that are in threads, it tells Claude to call `slack_read_thread` to get the full context of the conversation. The stated purpose is to let Claude accurately describe what you contributed. So the search tool `slack_search_public` finds the messages you sent, and `slack_read_thread` supplies the surrounding discussion for the ones that sit in threads, before Claude formats the update.